# Glossary of Terms for Claude Managed Agents

These entries define vocabulary used with Claude Managed Agents, Anthropic's pre-built agent harness that runs Claude in managed infrastructure and is currently in beta.

**Allowlist and blocklist.** Two alternative ways to control which domains the web search and fetch tools can reach. A developer may supply either kind of domain list, and neither is mandatory.

**Beta header.** A request header that opens access to experimental features and new model capabilities before they join the standard Claude API. Every request to a Managed Agents endpoint must carry one.

**Legacy ZDR exception.** The only case in which Managed Agents is eligible for Zero Data Retention (ZDR). It applies to self-hosted Claude Managed Agents, meaning the whole service running on your own infrastructure, under Legacy ZDR. In that arrangement you are the party that stores conversation history, sandbox state, and outputs. Outside it, Managed Agents is not currently eligible for ZDR.

**MCP server.** A connection from the agent to an external tool provider. It is one of the ways an agent reaches past its sandbox, the place where it runs commands and works on files.

**Research preview.** An access tier narrower than the beta. Two Managed Agents features sit in it: MCP tunnels and dreaming. Turning them on requires a request through the form at https://claude.com/form/claude-managed-agents. Despite the similar names, MCP tunnels are the preview feature, while MCP servers appear among the supported tools.

**Web search and fetch.** The built-in tools for searching the web and retrieving the content found at a URL. Their reach can be narrowed with a domain allowlist or blocklist.